**I disabled `web_search` on my Managed Agent. That covers both web tools, right?**

It covers only one. The built-in toolset in Claude Managed Agents (`agent_toolset_20260401`, beta `managed-agents-2026-04-01`) treats `web_fetch` and `web_search` as two tools, each configured under its own name. Your entry affects `web_search` and says nothing about `web_fetch`. To switch both off, the toolset's `configs` array of per-tool settings needs two objects in the JSON you post to `/v1/agents`:

```json
{
  "type": "agent_toolset_20260401",
  "configs": [
    { "name": "web_fetch", "enabled": false },
    { "name": "web_search", "enabled": false }
  ]
}
```

Set `enabled` to true on either one only when the job as described needs the web. For a general-purpose or open-ended job, leave both off.